**Why does the Claude API refuse a cache breakpoint on a temporary reminder? And will automatic caching trip over the same thing?**

A turn-scoped system message (`clear_at: "next_user_message"`, in beta in the Messages API with the `mid-conversation-system-clear-at-2026-08-21` header) is cleared, meaning it renders nothing, once a later user message exists. A cleared message is never part of a cache key, so a breakpoint on it could never match. The API rejects one with "cache_control is not permitted on a turn-scoped system message".

Mark the last block of the preceding user turn instead:

```json
[
  {
    "role": "user",
    "content": [
      {
        "type": "tool_result",
        "tool_use_id": "toolu_03",
        "content": "...",
        "cache_control": { "type": "ephemeral" }
      }
    ]
  },
  {
    "role": "system",
    "clear_at": "next_user_message",
    "content": "Request independent reads in one turn."
  }
]
```

Top-level automatic caching needs no special handling, because it skips turn-scoped messages when it picks a breakpoint.